**Off: a Publishing value in Claude organizations**

**Off** is the value of the **Publishing** setting that stops members of a Claude Team or Enterprise organization from publishing plugins to the organization. It has two visible effects. **Publish to org**, the option members normally use on a plugin's page, doesn't appear for them. Requests that were already waiting are hidden, and they stay hidden until publishing is turned back on.